Workspace isolation in the Message Batches API confines each batch and its results to the Workspace where the batch was created. Two kinds of access exist: API requests made in that same Workspace, and users who have permission to view Workspace batches in the Console. Downloading of batch results in the Console can also be disabled, either for the whole organization or for an individual workspace.